**Q: My integration has always read `target_organization_id` to find which org approved Centralized Management in the Claude compliance feed. Is that still the right field?**

No, `target_organization_id` is deprecated. On the `parent_organization_centralized_management_organization_updated` activity from `GET /v1/compliance/activities`, read `target_organization_uuid` instead. It holds the UUID of the organization whose approval changed, while the older field holds a value like "org_01HX...". One catch affects historical data: events recorded before `target_organization_uuid` existed don't have it set. If you process old activities, prefer the UUID and fall back to the deprecated field only when the UUID is missing. In Python, with `activity` as one parsed item from `data`:

```python
target = activity.get("target_organization_uuid") or activity["target_organization_id"]
```

The two formats differ, so record which one you stored.